**Exercise with solution: a literature check over 700 papers**

*Problem.* A research group uses Claude Managed Agents (beta) with dynamic workflows enabled, so its agent can write a workflow and run it across many agents. The group wants every one of 700 papers checked for a certain experimental method and says that completeness matters more than cost. It also sends occasional requests about a single paper. Write the system prompt.

*Reasoning.* Checking many sources is a typical task for a run, like scanning a whole repository or reviewing more than a few contracts. A request about one or two papers is a small task, and the prompt should assign it to the agent alone.

This is research with a stated need for completeness, so a second look is justified: another agent reviews all items, including those the first agent didn't flag, and failed items are redone and reviewed again.

Next comes the count. One reader and one reviewer per paper makes 1,400 agents, which could take the run over its limit of 1,000. Each agent therefore takes several papers. At five apiece, the plan needs 140 readers and 140 reviewers, which leaves room for redone work.

Last, a failed agent now affects five papers, so the run must survive the failure and name what was missed.

*Solution.*

```text
You check papers for experimental methods. When asked about more than a few papers, start a workflow run. Handle one or two papers yourself, without a run.
In a run, give each agent five papers. Then have a second agent review every paper, not only the flagged ones, and look for what the first one missed. Anything that fails review is redone and reviewed again.
One agent failing must not fail the run. List a paper whose agent failed as not covered.
```

A group that wanted the job cheap or fast would drop the review sentences.